Lena switched on history summarizing for her order-tracking agent, ran a short test, and saw nothing happen. Her requests never got beyond about 10,000 tokens.

She had passed only `{"enabled": True}` to `compaction_control`, the context compaction setting on `client.beta.messages.tool_runner` in the Anthropic Python SDK (0.74.1 or later). The optional field `context_token_threshold` sets the token count that triggers compaction, and its default is 100,000. A conversation that stays below that figure is not summarized.

To compact sooner, Lena sets a lower number in her tool runner call:

```python
compaction_control={
    "enabled": True,
    "context_token_threshold": 5000,
}
```

A Claude Cookbook tutorial from November 24, 2025 used 5,000 tokens for a support-ticket agent. Once the threshold is exceeded, the history is cleared and the task resumes from a summary. For Opus 4.6, server-side compaction is recommended over this SDK-level setting.